# How to review a morning report before the meeting

These five checks test a report against the rules of `daily-production-report`, a skill in Anthropic's Claude for Manufacturing plugin (a reference implementation that is not actively maintained).

1. **Look beyond OEE in the movers.** A week-over-week section showing only OEE (overall equipment effectiveness) leaves out the number that the plant manager reads first. Trend matters more than the snapshot: 68% means one thing after 61% last week and another after 74%.

2. **Confirm that MES and historian rows were untouched.** The skill blocks records from the `breakdown-diagnosis` skill that lack the `safety_flagged` field, but that rule does not extend to these export rows. They are not contract records and never have the field, so its absence is meaningless there. Blocking them would leave the report empty.

3. **Search the exceptions for false alarms.** A machine with no downtime, a supplier with no purchase orders in the window, or an item-master part with neither plan nor production is a genuine one-sided record. The `data-consolidate` skill classes it as Class 6, "report, do not alarm." It belongs in the separate "Checked, nothing wrong" block and in no exception count, since one false alarm stops a supervisor from reading the rest.

4. **Check that duplicate keys show two numbers.** A class 8 duplicate is counted from the query, by the rows colliding at the tab's grain, and the total rows and colliding rows both appear. In the skill's example, WO-88201 has three rows, of which two collide.

5. **Count the proposed moves.** The hard scope line in `reference/reschedule-scope.md` allows one or two traced reschedule moves and never a re-optimised day. The skill treats a schedule that looks plausible while quietly violating constraints as worse than having no proposal.